**We track our work in Linear. What ticket information does the sample Claude Code report from the monitoring guide repo pull in?**

Through the Linear MCP integration, the sample Claude Code Productivity Report in anthropics/claude-code-monitoring-guide reports issues completed, issues created, development issues in progress, completion ratio and average issue age. Its sample values are 9 completed, 15 created (6 development and 9 onboarding tickets), 6 in progress, a 60% completion ratio and an average age of 1 day. It also lists active development tickets grouped by priority. KAS-10, KAS-11, KAS-12, KAS-14 and KAS-15 fall under high priority, marked Urgent or High, and KAS-13 falls under lower priority. These tickets and counts are sample data, not a real team's results.